**The `@claude` mention in GitLab CI/CD**

`@claude` is the mention that asks Claude to act on a comment in the Claude Code GitLab CI/CD integration, which is in beta. It can appear in an issue, a merge request or a review thread. Two conditions apply. The comment must contain `@claude` with the at sign, not `/claude` with a slash. The mention trigger must also be configured, so that GitLab starts the Claude Code job when such a comment appears. Check both when Claude stays silent.